Customers of a furniture store's delivery assistant often type "Can you schedule my delivery?" and leave out the date, which the scheduling function marks as required. The developer wants the assistant to ask rather than pick a day.

Model choice on the Claude API matters here. When a prompt lacks the information to fill every required tool parameter, Claude Opus, the family that includes Claude Opus 5.6 (`claude-opus-5-6`), is much more likely to notice the gap and ask for the value. Claude Sonnet, the family that includes Claude Sonnet 5.6, might ask as well, especially when prompted to think before outputting a tool request, but it might instead infer a reasonable value. For this assistant, the developer can choose Claude Opus 5.6. If he stays with Claude Sonnet 5.6, he can prompt it to think before requesting the tool and still plan for inferred dates.